A platform engineer at a logistics company is reviewing third-party automation before her team adds it to their repositories. One candidate lets Claude answer questions and implement code changes on GitHub pull requests and issues, and she needs to record who looks after the code before she signs off.

The tool is Claude Code Action, a general-purpose Claude Code action for GitHub PRs and issues, published in the GitHub repository anthropics/claude-code-action. Its SECURITY.md file answers her question in one line: "This repository is maintained by Anthropic." She can enter Anthropic as the maintainer in her review. The same file also tells her where security problems should go: Anthropic runs its security program on HackerOne and asks that validated vulnerabilities in the action be reported through the HackerOne submission form.